# Building a drift monitor for the IP allowlist (Python SDK)

A drift monitor compares your own inventory of network ranges with the IP allowlist that Claude's Admin API returns. The endpoints are in beta, and the Python SDK sends the `admin-ip-allowlist-2026-10-22` header for you.

```python
import ipaddress
import anthropic

inventory = ["203.0.113.5/24", "2001:DB8:0:0::/48"]
expected = {str(ipaddress.ip_network(r, strict=False)) for r in inventory}

client = anthropic.Anthropic()
allowlist = client.beta.organization.ip_allowlist.retrieve()
stored = set(allowlist.ip_ranges)

print("unexpected:", stored - expected)
print("missing:", expected - stored)
print("version:", allowlist.ip_ranges_version)
```

**Normalize first.** The API stores each range in a normal form: `203.0.113.5/24` becomes `203.0.113.0/24`, a bare `203.0.113.5` becomes `203.0.113.5/32`, and `2001:DB8:0:0::/48` becomes `2001:db8::/48`. Comparing raw strings reports drift that doesn't exist. Sending two spellings of one network returns 400 `ip_allowlist_duplicate_range`, with that network in `ip_range`.

**Know what the version covers.** `ip_ranges_version` depends on the ranges alone. Identical lists share a version whether the allowlist is on or off, so the value can't reveal a switch in settings.

**Pace the polling.** Each organization gets 300 reads and 60 writes per minute, counted apart from other Admin API endpoints. A write that changes nothing still uses quota, so write only when the sets differ. On 429, wait for the time in `retry-after`.

**If the monitor also corrects drift,** it sends the version that it read. A 409 `ip_allowlist_version_mismatch` means that the version doesn't match the stored list: read again, reapply the change and resend. A 409 `ip_allowlist_busy` means that another change to the organization was in progress: resend after a few seconds.

**Drift shows what changed, not who changed it.** With the Compliance API set up, its Activity Feed records each range added or removed. Without it, a Claude Console organization has no record of who made a change. Alert when the feed reader gets a 403, because a write can block that system.